Imagine file frames timing out again and again while your AI security server returns prompt and tool call verdicts correctly. In Inference hooks, available only to Claude Enterprise organizations, the healthy checks are not insulated from that problem. Sustained webhook failures attributable to the server are counted across all three frame kinds, and they can halt enforcement entirely. Anthropic then stops calling the server, and the organization's failure handling setting governs every request. The shared mechanism behind this is the circuit breaker.